A Pro, Max, or Ultra subscriber who wants data from Claude Cowork's retired Dispatch beta in their Claude account can have it uploaded from the computer into a new private project named "Claude Dispatch." If the account lacks the new version of projects, the copy enables it, so a wait of a few minutes is possible. The Claude Desktop button that does this is "Copy to project." It is unavailable to accounts under zero data retention or other compliance restrictions.